A code reviewer on a car-wash loyalty app asks whether the new Go integration survives a brief server hiccup, since the pull request contains no retry logic at all.

With default settings it has some cover already. The Anthropic Go SDK retries certain errors up to two times, so a request to the Claude API gets three attempts in all. For most methods, including `client.Messages.New()`, the retried failures are connection errors, timeouts, 408 Request Timeout, 409 Conflict, 429 Too Many Requests and 5xx server errors.

The reviewer should know one exception. Some create methods, such as `client.Beta.Agents.New()`, are retried in only two cases, to avoid duplicate resources: a 429 response, or a failure to connect where the request was never sent. After any other error from such a method, check whether the resource exists before calling again.